**Managed Agents: my prompt says /data.csv, but where did the file actually go?**

*I attached a file resource with `mount_path: "/data.csv"` and told the agent to open `/data.csv`. I assumed an absolute path meant the filesystem root.*

It looks that way, but in Claude Managed Agents (beta) the `mount_path` of a `file` resource is rooted under `/mnt/session/uploads/`. Take this entry in a session's `resources` array:

```ts
{ type: "file", file_id: file.id, mount_path: "/data.csv" }
```

It puts the file at `/mnt/session/uploads/data.csv`, not at `/data.csv`. The resource definition is fine, and the prompt is what needs to change. Whenever you point the agent at an uploaded file, spell out the full location: "Analyze `/mnt/session/uploads/data.csv`."